Priya, a freelance developer, has been asked to automate parts of a dental chain's phone system and wants to know which calls exist before quoting a price. The Zoom plugin in Anthropic's knowledge-work-plugins GitHub repository, under `partner-built/zoom-plugin`, includes a file for this: `skills/rest-api/references/phone.md`. It is an inventory of Zoom Phone API endpoints, all under the base URL `https://api.zoom.us/v2`, with methods and paths generated from Zoom's official API Hub OpenAPI document. Operations are grouped by tag. Four of those tags are IVR with 2 operations, Line Keys with 3, Monitoring Groups with 9 and Outbound Calling with 24. The file is meant for endpoint discovery. Scope names are defined per operation, so Priya should check each API Hub operation page for the exact scopes before she implements anything.